Once the Admin API has registered your Google Cloud bucket for Enterprise Frontier Safeguards (beta) customer-owned storage, the next step moves to the Claude Console. Confirm that you're in the same Anthropic organization that made the registration, go to Data retention, and choose **Organization**. The registered bucket has a **Finish setup** button next to it. After clicking it, pick **Terraform** and type the Google Cloud project's ID. The download, which belongs in an empty folder, is named `customer-bucket-setup-gcs.tf`.